**Catalog in one place, archive in another**

An organization may publish its plugin catalog at one origin and keep a plugin's archive at a different one. With Claude Desktop on 3P, that split leaves the plugin off the **Plugins** page even though the marketplace itself loads. When troubleshooting an absent plugin that ships as an archive, compare where the two files are hosted, and move the archive so that it comes from the same origin as the marketplace's `marketplace.json`.